Mei maintains a test rig for a hospital scheduling app's interface. She needs to recognize the moment the model asks for a picture of the display, and she wants to know where settings for that action are kept. In the computer toolset of the Claude Messages API, the action is `screenshot`, which takes a screenshot of the screen. Its block type is `ComputerScreenshotToolUseBlock`, and its input type is `ComputerScreenshotInput`. Her code can identify it by two fields:

```json
{
  "name": "screenshot",
  "toolset_name": "computer"
}
```

Settings for the action live in a separate object. `ComputerScreenshotConfig` holds the config overrides for `screenshot`. The neighboring action has its own counterpart: `ComputerScrollConfig` holds the config overrides for `scroll`. Mei therefore matches on the block to detect the request and looks to the config object to override the action's defaults.